Two colleagues can type an identical question into their company's Claude search project and receive different results. The reason is that each person's view is restricted to what their own permissions allow in every connected system. This behavior is described as permission-aware search, and it is how enterprise search ("Ask Your Org") works for Claude Team and Enterprise organizations.